**Why dropping a header unlocked file expiration and paging**

A developer who wants uploads to expire, or who wants to page through or filter a file list on the Claude API, has to check which headers the request carries. From August 19, 2026, leaving off `files-api-2025-04-14` selected the Files API's current response format. In it, expiration is requested at upload with `expires_in_seconds` and shown on file objects as `expires_at`, list results paginate through `page` and `next_page`, and the list filter is `ids[]`.